A HIPAA-enabled organization on the Claude API may record metadata about its end customers, as long as protected health information (PHI) stays out of it. Such records exclude prompts and Claude's outputs, yet they are covered by neither HIPAA readiness nor zero data retention (ZDR); standard retention policy applies to them up to the point the record is deleted. The records are user profiles, managed through `/v1/user_profiles`.